The `gateway` value of `inference.provider` sends model calls from a self-hosted Claude Managed Agents server to a model gateway that you run. It is paired with `inference.gateway.format`, which you choose from these values:

* `anthropic-messages` is for a gateway that accepts Claude API requests but uses short-lived tokens, a credential in another header, or its own model IDs.
* `bedrock-invoke` is for a gateway that accepts Amazon Bedrock's InvokeModel format.
* `vertex-raw-predict` is for a gateway that accepts the `rawPredict` format of Claude Models on Google Cloud (Google managed).

A gateway that takes the same requests as the Claude API with one long-lived credential can stay on the default provider.